**I was relying on `fromArray()` to blow up when a `#[Constrained]` attribute had bad arguments. After upgrading the PHP SDK it stays quiet. Is the check gone?**

Only partly. Starting with version 1.21.0 (2026-12-14) of the Anthropic PHP SDK (anthropic-sdk-php), a `#[Constrained]` attribute with invalid arguments no longer made `fromArray()` on a `StructuredOutputModel` throw, provided the property's value is not an array. The reason is that `fromArray()` stopped looking up a property's class unless its value is an array. Building the schema from the class still threw on those invalid arguments, so the mistake is still caught at that step. If your tests expected the exception from `fromArray()`, move that expectation to the code that builds the schema.